Setup token cleanup is still required when the certificate authority (CA) you are replacing on a Claude Enterprise MCP tunnel has already been revoked. Only revoking the old CA drops out. If your procedure used a setup token, ask an Owner to revoke it, and on Helm remove the `tunnel-setup` Secret as well. A leaked connect token changes the order: its replacement is deployed first. Apart from these adjustments for a revoked CA, the ordinary procedure for what you supplied applies.